**Q: Does Claude get a separate allowance for its reasoning, on top of the output cap I set?**

It doesn't. In the Claude API, `max_tokens` is one limit for thinking and text combined, and Claude writes nothing past it. Tokens spent on thinking leave fewer for the visible answer. This makes `max_tokens` the setting to use when you want a hard limit on output.

Two details affect how you count. In a tool loop, the limit belongs to each request, not to the loop as a whole. And a request that uses server tools can call the model more than once, so the `usage.output_tokens` it reports may be larger than the `max_tokens` you sent.